**Q: I'm reading through the skill files and keep seeing R1 to R8. What are those?**

They are the eight differentiation rules that Step 3 of Anthropic's k12-lesson-differentiation skill applies to every differentiated lesson. The rules live in the reference file for each subject (math, ELA, science, social studies):

- R1: output structure
- R2: standard scope preservation
- R3: tier entry points
- R4: below-level scaffolds with a density cap
- R5: required pedagogical infrastructure
- R6: invisible modifications
- R7: within-level progressive scaffolding
- R8: scope/defaults

This structure is shared across subjects, but the content is subject-specific. Scaffold types, tier entry points and extension quality tests differ from one subject to another. Claude is told to apply all eight rules, not a selection.